Getting more from every token is the shared purpose that Anthropic gives for a set of patterns it says developers can apply to their agents. Five items make up the set: prompt caching; tool search, programmatic tool calling and compaction, which keep context lean for long-running agents; and the advisor strategy, offered as a cost-effective intelligence boost. All five are presented in "Getting more out of the Claude Platform", a Code with Claude session.